Given a module path, a behavior to pin down and a command to run, a subagent can add focused tests, execute them and send back pass/fail status, the relevant output and the paths of its new files. If the code being tested appears faulty, it says so in its report and does not edit non-test code. Claude Managed Agents (beta) supports this role as a test-writer specialist, whose `system` prompt sets the rules and whose `description` (Python SDK) tells the lead what to supply:

```python
description="Writes and runs tests. Give it the module path, the behavior to pin down, and the test command; it adds test files, runs them, and reports results with output.",
```